**Telling Claude which functions are available**

To make a function callable through the Claude API, a developer supplies three things about it: what it is called, what it does, and what input it accepts. These are written as a JSON schema with a name, a description and an input schema. All such definitions are gathered into one list and sent in the request body under `tools`. In TypeScript, with `client` as the SDK client and `messages` as the conversation:

```typescript
const tools = [
  {
    name: "get_weather",
    description: "Get today's current weather for a city.",
    input_schema: {
      type: "object",
      properties: {
        city: { type: "string", description: "The city to check" }
      },
      required: ["city"]
    }
  }
];

const response = await client.messages.create({
  model: "claude-sonnet-5",
  max_tokens: 1024,
  messages,
  tools,
});
```